**Action, output and constraints in one sentence**

When the first sentence of a prompt names an action, an output and the key constraints, Claude has the task in front of it immediately. In "Generate a one-day meal plan for an athlete that meets their dietary restrictions," the verb "generate" is the action and the meal plan is the output, while the one-day span, the athlete and the dietary restrictions are the constraints. Claude Academy's "Claude with Amazon Bedrock" course presents this as the product of its "being clear and direct" technique.